# A conversation about changing the signing secret mid-outage

*Two colleagues at a Claude Enterprise organization talk while the Inference hooks circuit breaker is tripped, meaning that their AI security server, which normally returns allow or deny verdicts, is no longer being called for checks.*

**Priya:** The server fix ships in ten minutes. I'd like to click **Rotate secret** under **Request signing** while we wait.

**Tomas:** You can, but it costs us the automatic reset. Right now Anthropic sends test requests in the background, and a valid allow or deny from the server would reset the breaker. Change any Inference hooks setting after the trip and those tests stop. Rotation counts as a change.

**Priya:** Then how would we recover?

**Tomas:** Fix the server and turn **Enforce verdicts** back on. That resets it.

**Priya:** What about switching **Allow for your organization** off and on?

**Tomas:** Turning it back on does clear the trip, but it forces **Enforce verdicts** off as well. We'd be inspecting nothing until someone enabled enforcement again.

**Priya:** Suppose I rotate. How long do both secrets stay valid?

**Tomas:** There's no overlap period. The cutover is immediate, and no request ever carries signatures from both. Separately, requests signed with the previous secret can still arrive for a short while after a rotation, so the server has to be ready for that switchover.

**Priya:** If I need the old value later, can I look it up?

**Tomas:** Not after rotating. And the new secret is displayed once only. It's the same button that read **Generate secret** back when we had no secret and created our first.

**Priya:** I'll wait until enforcement is running again.